An unset `prefix_mismatch_behavior` is a trap on the Claude API. The field governs the prefix check of preserved thinking, which compares a replayed thinking block's `signature` with the system prompt, tools and earlier messages now being sent. Its defaults differ by model and by surface, so omitting it on Claude Fable 5.2, Claude Haiku 5.5 or another preserved-thinking model gives no uniform result. One possible result is that the check is recorded but not applied. Send `"error"` or `"drop_block"` explicitly, under the header that enables the field.